Output of `DROP DATABASE` and `CREATE DATABASE`, followed by no error, signals that a self-hosted Claude Managed Agents backup loaded correctly on Docker Compose. Any error means correcting the cause and rerunning the same command, which drops an existing restored database, recreates it, and pipes the `age`-decrypted dump into `pg_restore`:

```bash
docker compose exec -T postgres sh -c 'psql -U "$POSTGRES_USER" -d postgres \
    -c "DROP DATABASE IF EXISTS ${POSTGRES_DB}_restored" -c "CREATE DATABASE ${POSTGRES_DB}_restored"' \
  && age -d -i cma-backup.agekey cma_server-<old-version>.dump.age \
  | docker compose exec -T postgres sh -c 'pg_restore -U "$POSTGRES_USER" -d "${POSTGRES_DB}_restored" --no-owner --exit-on-error'
```

Substitute your paths for the backup and key files. The `postgres` container supplies `$POSTGRES_USER` and `$POSTGRES_DB`, so those stay unchanged.